**Do two sessions share a box in the Managed Agents cloud environment? And is it a bare OS or is something on it?**

They don't share, and it isn't bare. In a Claude Managed Agents (beta) cloud environment, the option where Anthropic runs the sandbox, every session receives a fresh Linux container of its own on Anthropic-managed infrastructure, isolated from other sessions. Common languages, databases, and utilities are already installed in it.

Two things remain your decision: the network rules for the environment, and any extra packages to install. If your agent depends on a library that the container doesn't include, you choose it as an extra package. The preinstalled software applies only to cloud environments, since a self-hosted sandbox has whatever your worker provides.